**Waiting won't bring the agent back at the budget limit**

A dynamic workflow run in Claude Managed Agents (beta) emitted `workflow_run.status_ended`, but the session was already paused on spending at that moment, and the agent stays silent. More patience doesn't help. The agent's turn on the run's ending notice depends on an action by the client, and two actions qualify: raising the session's budget or removing it.